**When an MCP server sends a freshness period below zero**

Suppose a Model Context Protocol (MCP) client calls `tools/list` and receives this result:

```
{ tools: [...], ttlMs: -1 }
```

The client SHOULD disregard the negative integer and act as though the server had sent 0, so the tool list counts as stale from the moment it arrives. The field involved is `ttlMs`, the time to live in milliseconds, and the error-handling rule is defined in SEP-2549 "TTL for List Results". That proposal was created 2026-04-09 and is Final; authoritative requirements live in the current MCP specification.